**I got a `compaction` block back from the Messages API. Do I append it after the old messages?**

It replaces them. The signed `compaction` block summarizes the messages you sent, so on later requests you send that block first and leave out the messages it covers. The flow has two parts. First, make a request with the top-level `compaction` parameter, and the API returns the block. Then build your following requests with the block at the start, in place of the summarized history. This on-demand compaction was added to the Messages API on the Claude API on September 14, 2026, in beta with the `compact-2026-09-04` beta header.